**Q: I've been timing my requests to guess whether Claude's prompt cache is being used. Surely there's something more direct?**

There is: check `cache_read_input_tokens` in the usage stats of the Claude API response. This field shows how many tokens were read from the prompt cache, so it confirms a cache hit, meaning a call that reused stored tokens instead of processing them again. In Python with the Anthropic SDK, where `response` comes from `client.messages.create`:

```python
print(getattr(response.usage, "cache_read_input_tokens", 0))
```

Check it on the second call with the same content and `cache_control`, because the first call only creates the entry. When the Claude Cookbook tutorial (August 14, 2024, `claude-sonnet-4-5`) made its second cached call, this field reported 187,347 tokens.